**Availability and cost of the security-guidance plugin**

The security-guidance plugin, which has Claude Code review Claude's own code changes for vulnerabilities, is available on all plans. Its cost depends on the layer. The per-edit pattern check is a string match that calls no model, so it adds no cost. The end-of-turn review and the commit review do call a model, and each spends additional usage that counts toward the user's usage like any other Claude request.